An OpenTelemetry collector that requires authentication needs a credential on each delivery from the Claude API, typically in an `authorization` header. Once registered, that value cannot be read back: responses list just the names in `header_names` and never include the values. The place to supply such name and value pairs when creating a telemetry destination through the beta endpoint `POST /v1/organizations/telemetry_destinations` is the `headers` map.